The Files API on Claude Platform has a rate limit of its own, set per organization. Upload, list, retrieve, download and delete operations all share that single limit. It is separate from the Messages API rate limits, which are measured in requests per minute (RPM), input tokens per minute (ITPM) and output tokens per minute (OTPM) for each model class.